**Does my key cover the same things on Claude Platform and Claude Enterprise?**

*A colleague set up a customer key on Claude Enterprise and told me what it encrypts. I'm on Claude Platform, so can I just reuse their notes?*

Don't assume they carry over. With customer-managed encryption keys (CMEK), Anthropic encrypts certain stored data using a key from your own cloud key service, and the product you're on determines three things: what your key encrypts, what remains under Anthropic's key, and which features turn off or behave differently. Claude Platform and Claude Enterprise each have their own coverage description. Check the features and kinds of data you care about against the Claude Platform coverage before setting up a key.